**I had assumed Harvey was only for law firms. Is that right?**

No, not according to Harvey's Claude Marketplace listing. The listing names two kinds of users, global law firms and Fortune 500 enterprises, so large companies appear alongside firms. It also describes Harvey in broader terms than legal practice alone, calling it "the operating system for legal and professional services." The four uses the listing attributes to these customers are contract analysis, due diligence, compliance, and litigation. Keep in mind that this is the provider's own description of Harvey, a legal AI platform powered by Claude, and the marketplace makes providers responsible for their product descriptions.